An organization that wants its processes and operational knowledge available inside an AI assistant such as Claude can find a plugin for that purpose in the Claude marketplace. The listing sums up the purpose in four words, "Explore your org's processes", and the plugin it presents is named Within.